**Q: I've got an `IStatisticSettingContext*` from the Zoom Meeting SDK on Windows. Which calls give per-media stats, and which fields do I read?**

The service quality example in the Zoom plugin for Claude (Anthropic's `knowledge-work-plugins` repository) uses three calls: `QueryVideoStatisticInfo`, `QueryAudioStatisticInfo` and `QueryShareStatisticInfo`. Each fills an `ASVSessionStatisticInfo` struct passed to it. The example reads `latency`, printed in ms, for all three, and `packetLossAvg`, printed as a percentage, for video. Here `statsSettings` is the context pointer:

```cpp
ASVSessionStatisticInfo videoInfo;
statsSettings->QueryVideoStatisticInfo(videoInfo);
std::cout << "Video latency: " << videoInfo.latency << "ms" << std::endl;
std::cout << "Video packet loss: " << videoInfo.packetLossAvg << "%" << std::endl;

ASVSessionStatisticInfo audioInfo;
statsSettings->QueryAudioStatisticInfo(audioInfo);

ASVSessionStatisticInfo shareInfo;
statsSettings->QueryShareStatisticInfo(shareInfo);
```